**Q: Minimum TypeScript SDK version for handling Claude Code managed settings through the Admin API? Also, when did `image_dimensions_too_large` show up?**

Claude Code managed settings were added to the Admin API in version 1.11.0 of the Anthropic TypeScript SDK, released on 2026-11-19. That release also added the `sandbox_egress_restricted` error to the Admin API plugin methods, so code that calls those methods should account for it.

The `image_dimensions_too_large` error code came one day later, in version 1.12.0 (2026-11-20). To have all three, use 1.12.0 or later.